**Q: My understanding is that I can turn on progress tracking in Claude Code Action and still keep my own prompt. Correct?**

That is correct. According to the Claude Code Action solutions guide, progress tracking, enabled with `track_progress: true`, works with custom prompts: your prompt becomes custom instructions while the GitHub context is maintained.

The guide names three other benefits. It provides visual progress indicators, showing an "In progress" status with checkboxes. It preserves full context by automatically including all pull request details, comments and attachments. It is also described as migration-friendly, suited to teams moving from v0.x who miss tracking comments. The guide's own tracking example combines `track_progress: true` with a custom review prompt.